**Can someone show a working cache pre-warm call in the Python SDK?**

This call writes the Claude prompt cache for a system prompt on Claude Opus 5.6 without generating output. `SYSTEM_PROMPT` holds the text your real requests share.

```python
client.messages.create(
    model="claude-opus-5-6",
    max_tokens=0,
    thinking={"type": "adaptive"},
    output_config={"effort": "high"},
    system=[{
        "type": "text",
        "text": SYSTEM_PROMPT,
        "cache_control": {"type": "ephemeral"},
    }],
    messages=[{"role": "user", "content": "warmup"}],
)
```

Setting `max_tokens=0` makes it a pre-warm, and `cache_control` marks where the entry is written. The `thinking` and `effort` values are only examples, so replace them with whatever your real traffic sends. Both settings are rendered into the prompt, and a mismatch can write an entry that real requests never hit.